In a planning ticket for a factory-maintenance assistant, someone wrote "Foundry: twelve models can decline a request." The assistant's deployment is Microsoft Foundry (hosted on Azure), and for that option the number is wrong.

The ticket is about classifier refusals. Safety classifiers check requests and responses, and when one declines, the Messages API returns a normal response with `stop_reason` set to `refusal`. On Microsoft Foundry (hosted on Azure), this is available for only five models: Claude Opus 5.5, Claude Opus 5, Claude Sonnet 5.6, Claude Sonnet 5.5 and Claude Haiku 5.5.

The twelve-model figure belongs to Microsoft Foundry (hosted on Anthropic), which also lists Claude Opus 5.6 and versions 5.2, 5.1 and 5 of both Claude Fable and Claude Mythos. None of those seven is listed for the Azure-hosted option. The developer should correct the ticket to name the hosting option and scope refusal tests to the five models.